**Worked example: a GUIDE keyword campaign with the Chatamatic plugin**

The Chatamatic plugin on the Claude marketplace includes a component called comment-to-dm, and that component's description offers a sample prompt: "Comment GUIDE and I'll send you…". This example follows that prompt through a campaign, using the behavior that Chatamatic's listing describes.

Suppose a creator has written a free guide and wants to give it to people on Instagram.

1. **Setup.** The creator sets up the campaign from their AI, which is what the plugin is listed for. The comment-to-dm component covers setting up both comment-to-DM and keyword DM campaigns with Chatamatic, DM being short for direct message.
2. **The invitation.** The creator tells the audience which word to use, with a line that begins "Comment GUIDE and I'll send you…". Here GUIDE is the keyword.
3. **The trigger.** A reader comments GUIDE. The component's description names three ways that a campaign can be triggered: someone comments, DMs or messages a keyword.
4. **The delivery.** Chatamatic sends the reader what the creator is offering. The listing gives three kinds of item: a link, a freebie or a lead magnet, meaning a free offer used to attract prospective customers. In this case the item is the guide.

Instagram is only one of the options. The plugin's listing also names Facebook, Threads, LinkedIn and WhatsApp as platforms on which these campaigns can be set up.